**Is removing someone from the organization reversible for their API keys?**

*A developer is taking a few months off. I planned to remove her from our Claude Platform organization and invite her back later, expecting her scripts to resume working.*

Her scripts won't resume with the same keys. Removing a user from the organization archives their personal API keys, and a later re-invitation does not restore archived keys. When she returns, she has to create new keys and put them into her scripts.

Before removing her, check whether any shared job depends on one of her personal keys. A service account key, by contrast, keeps working even if the user who created it is removed.